**I'm new to security operations. Why wouldn't a big company just load every log into its SIEM? The Vega story treats that as a real problem.**

In theory it could, but the Claude case study on Vega, an agentic cyber defense company, says that ingesting everything into a security information and event management (SIEM) platform is often too complex and cost-prohibitive at enterprise scale. Teams typically ingest only the fraction they can afford, and whatever falls outside it becomes a blind spot. Eli Rozen, Vega's Co-founder and CTO, said this matters more with AI: "AI agents are only as effective as the data they can access, and most security architectures are either too fragmented or too slow to support agentic cyber defense at scale."